Next quarter's budget is due, and the founder of a podcast show-notes generator has to estimate the Claude API bill if the product leaves Claude Fable 5 for Claude Fable 5.2. A typical month uses 100 million uncached input tokens and 10 million output tokens.

All three prices below are lower on Claude Fable 5.2. They are in USD per million tokens:

| | Claude Fable 5 | Claude Fable 5.2 |
|---|---|---|
| Input | $10 | $8 |
| Output | $50 | $40 |
| Prompt cache reads | $1 | $0.20 |

At identical token counts, the month costs $1,500 on Claude Fable 5 and $1,200 on Claude Fable 5.2. The cache read price differs by model, so $0.20 is not a platform-wide figure. The two models share a tokenizer, but the founder should still re-baseline cost on real traffic after migrating.